The booking bot for a karaoke venue lets Claude call tools that hold rooms and look up song lists. Its developer has just added `strict: true` to those tools. In the team wiki he finds a note on what gets stored when Claude returns schema-shaped JSON, and he can't tell whether tools need a note of their own.

One note serves both. On Claude Platform, `strict: true` on a tool is strict tool use, and it runs through the same grammar pipeline as structured outputs, the feature that makes a response follow a JSON schema. The qualified zero data retention (ZDR) terms of structured outputs therefore extend to it. Prompts and Claude's outputs are not stored. Caching is limited to the JSON schema, for up to 24 hours since last use. His note should also carry the caveat that restrictions apply to Covered Models.